Should a hostname in the settings file include its port? On a self-hosted Claude Managed Agents server being configured for beta workload authorization grants (OAuth access tokens per agent), it depends on the list. For allowed hosts the answer is yes, since a portless entry permits every port; name each one you use under `mcp.allowed_hostnames`. A newly added private host whose DNS records are under your control also appears, this time without a port, under `mcp.private_hostnames`.